Require SSO must be turned on for both the old and new domains during a Claude email domain change with Google Workspace SSO, using the custom attribute method that applies without directory sync (SCIM). Without it, users who sign in another way with their new address land in a new, empty account. The order is: change the primary email for two or three test users, confirm their chats are there after SSO sign-in, turn on Require SSO, then change everyone else.